# A Conversation About Swapping Models Mid-Task

*Two engineers discuss a Claude Managed Agents session (beta, header `managed-agents-2026-04-01`) that is an hour into a refactoring job.*

**Ines:** This session runs on `claude-sonnet-5-5`. I'd like to move it to `claude-opus-5-5` for the remaining steps. Can I put `model` in a session update?

**Tomas:** No. Once a session exists, `tools` and `mcp_servers` are the only agent fields that can change. For another model you create a session and use agent configuration overrides, which give that session values that differ from the agent's. That route covers `model`, `system` and `skills`.

**Ines:** What about the `inference_geo` pin? It feels like a setting rather than a model choice.

**Tomas:** It's part of the agent's model configuration, so it's locked for a session in progress as well. You have two chances to set it. One is when you save the agent. The other is at session creation, where a `model` override can set the pin or clear it for just that session.

**Ines:** Then suppose I keep the model and only want new standing instructions, such as a naming convention we settled on this morning.

**Tomas:** The configured `system` field stays as it is until the session ends. But you can add to the guidance: send a `system.message` event, which appends system-level guidance mid-session. That only works on models that support it, so confirm support before you rely on it.

**Ines:** And it appends, so the original prompt is still there.

**Tomas:** Right. If the original text itself has to differ, that's a `system` override on a new session. In the Ruby SDK the field is `system_`; C# and Go use `System`.